# Decision guide: what to upload in Claude for Government

An administrator in Claude for Government first decides whether the need calls for a plugin at all. If Claude needs access to another service, such as the agency's own search tool, that is a connector's job. If the goal is to change how Claude works, through skills, slash commands, sub-agents, hooks or MCP servers declared in a package, that is a plugin's job.

For plugins, the **Plugins** card accepts a single `.zip` or `.skill` file, and the right form depends on what is being delivered.

| What you have | What to upload | File size limit |
|---|---|---|
| One skill | Its `.skill` file or a zip of its folder | 10 MB |
| Several skills that belong together | One plugin package | 10 MB |
| A set of plugins, such as a repository that publishes several | A marketplace archive | 15 MB |

A lone skill needs no manifest from you, because it is added as a plugin under the `name` in its `SKILL.md`. Several skills are bundled in a plugin package, which at its smallest is `.claude-plugin/plugin.json` plus a skill folder under `skills/`. Scripts and binary assets in that upload cause a rejection.

A marketplace archive lets you select which of its plugins to add. Each plugin must sit in its own subdirectory, with the marketplace listing pointing at it. Only plugins packaged inside the archive are added, so a listing entry for a plugin hosted elsewhere is skipped.

One more limit applies after unpacking: a plugin package can hold up to 50 MB of uncompressed content, whether it arrives alone or inside a marketplace archive.